Helen coordinates training for a small veterinary practice and wants to spread an AI course over several staff meetings. She needs the outline to plan the sessions.

The Claude Academy course "AI Fluency for small businesses" has five parts:

1. Introduction and AI Fluency framework (2 lessons)
2. How AI works (1 lesson)
3. The Description-Discernment loop (1 lesson)
4. The Delegation-Diligence loop (1 lesson)
5. Putting it all together (2 lessons)

The two loops take their names from the four competencies of the 4D Framework: Delegation, Description, Discernment, and Diligence. In the introduction, learners articulate their values, goals, and constraints so that every future AI interaction starts from the right context. Helen could ask staff to think about those three things before the first meeting.